**Q: If a supplier ignores my required bid format, I assume the practical move is to quietly reformat it on my end, since pushing back will just annoy them. Correct?**

A: The Claude for Manufacturing plugin advises the opposite. Its supplier-quote-request skill has a bid-comparability reference that says, "A required format that carries no consequence is a suggestion." The quote request should state plainly that a bid returned in a different shape will be sent back for restatement rather than normalised on the buyer's side. As for pushback, the reference's claim is that most suppliers comply immediately, because the request is reasonable and the alternative costs them time too.